**Q: I'm new to MCP. I've got a server running with some tools on it. What does the "client" actually do, and why do I need one?**

In the Model Context Protocol (MCP), the client is the component that lets your application communicate with an MCP server and access its functionality. Your server defines what is available, and the client is how your application code reaches it.

Think of the client as a bridge with your application code on one side and the MCP server on the other. Once that bridge exists, you can expose the server's functionality to Claude, for example by passing along the server's tools so that Claude can request them. Other parts of your system can use the same client to reach the server as well.